A geometry-proof tutor sends Claude's thinking blocks back with each request. It receives a finished summary of the early session, but the developer prefers to hold it until the student completes the current proof, several exchanges later.

Background compaction, the Claude API beta (header `compact-2026-09-04`) that writes a summary while the conversation continues, calls for a prompter swap. After the compaction block arrives, the very next request should carry the swapped history: the block, followed by the turns added since the compaction request went out. This timing keeps valid the thinking produced while the summary was being written.

The tutor should therefore check for a finished compaction before each request and swap first. Turns that arrived during the wait are kept turns. On a model with preserved thinking, the thinking in them stays valid only while the conditions for kept thinking hold.